`shared.t1` through `shared.tN` are the numbered `lesson.json` entries for a science lesson's investigation and explanation tasks in the `k12-lesson-plan-creation` skill, part of Anthropic's anthropics/k12-teacher-skills repository. Each entry has a `teacher` facilitation script and a `student` field holding the task as students read it. An optional `stimulus` list contains data-table or diagram blocks that appear on both the teacher and student pages.

```
{teacher: <facilitation script>, student: <the task as students read it>, stimulus?: [data table or diagram blocks both pages show]}
```